A beta header on Claude Platform gives a request access to an experimental feature or a new model capability that isn't yet part of the standard API. Resumable Messages show the pattern. They let a long Claude response stop and be completed by a later Messages API request, they are in beta on select models, and they sit behind this header:

```http
anthropic-beta: resumption-2026-10-08
```